# Troubleshooting: a Rust project using the `anthropic` crate stops building

**Symptom.** A project that calls the Claude API through the `anthropic` crate does not compile, either after a dependency change or on a new machine. Work through these checks in order.

**Check 1: Did the crate version cross from 0.0.x to 0.1.0 or later?** That boundary separates two libraries. Releases up to 0.0.9 were a community SDK by Abdelhamid Bakhta (@AbdelStark), who handed the name to Anthropic. Releases from 0.1.0 are the Anthropic SDK for Rust, now in public beta, and they have a different API. If your code was written for the community SDK, you can either port it or stay on the old release, which is archived but can still be used:

```toml
anthropic = "0.0.9"
```

**Check 2: Is the dependency present?** The Anthropic SDK for Rust is installed with:

```sh
cargo add anthropic
```

**Check 3: Does the machine meet the requirements?** The Anthropic SDK for Rust has three:

- The Rust version must be 1.94.1 or later.
- A C compiler must be available for the default TLS library.
- A tokio runtime is needed for the default HTTP client.

A build machine with an older Rust toolchain or without a C compiler misses one of these conditions even when the application code is correct.

**If the problem remains.** Report it by filing an issue in the GitHub repository `anthropics/anthropic-sdk-rust`, which is where bug reports for the Anthropic-maintained SDK go.